Custom tools and webhook-triggered operation (waking on `session.status_run_started`) narrow the choice of self-hosted worker for Claude Managed Agents (beta). Between the two ready-made kinds, only the Python, TypeScript, and Go SDK workers handle them, and the `ant` CLI handles neither. If you need only continuous always-on polling or one sandbox per session, both the CLI and an SDK worker fit.